A team that accesses Claude through Microsoft Foundry and writes its application in TypeScript or JavaScript uses a client made for that platform. The Anthropic TypeScript SDK supports Foundry through a separate npm package, which is added to the project like this:

```bash
npm install @anthropic-ai/foundry-sdk
```

With `@anthropic-ai/foundry-sdk` installed, the Foundry client available to the code is `AnthropicFoundry`.